**We already embed Zoom Contact Center on the web. I suspect I can't just assume the same lifecycle for the app path when we move to iOS. Am I right?**

You are. According to the Contact Center iOS runbook in the partner-built Zoom plugin from anthropics/knowledge-work-plugins, the Contact Center app path and the web embed path follow different lifecycle rules. The runbook's very first check is to confirm the integration surface, meaning the channel target and the integration mode you are using for iOS. When a mobile SDK is involved, it adds two more things to verify: the native service lifecycle and the order in which listeners are registered.